To call up a particular capability by hand in Claude Desktop's Code tab instead of waiting for Claude to pick it, start the prompt with `/`. If you prefer the mouse, click **+** and choose **Slash commands** to look through the options. These entries include skills, the extensions that add to what Claude Code can do. Direct invocation is optional, because Claude also brings in a skill on its own whenever that skill is relevant.